Turning call notes into something a customer can receive involves two Anthropic products. An RFP response, drafted from the sales team's answer library with changes tracked so a reviewer can check them, is the job of Claude for Word. A proposal in the team's template, assembled from pricing, the account brief, and the Gong transcript, is the job of Claude for PowerPoint.